A product manager imported her export file into Claude Desktop on third-party (3P) on a new laptop. Her sessions arrived, but her connector tokens are missing, and a local MCP server that she had added has no value for the environment variable that held its token. She suspects a broken import.

The import worked as designed. When a user exports data to move to a new device, some items stay on the old device: sign-ins, connector tokens, saved provider API keys, and the values of environment variables for the local MCP servers that users added. For those servers, the export carries the commands, arguments, and environment variable names, so the names appear without their values.

She has to supply those credentials again on the new laptop. Secrets written inside sessions, project files, or MCP server arguments do travel in the zip file, which isn't encrypted.